A sailing club's noticeboard posts a daily summary that must begin with "Conditions:" and no greeting. Its script runs on Claude Opus 4.5 and trims chatty first lines by hand.

A prefill handles this on the Claude Messages API. It is an `assistant` message placed last in `messages`, and it sets how the response starts, whether to fix a format or skip a preamble:

```json
[
  {"role": "user", "content": "Summarize: wind 12 knots, calm sea."},
  {"role": "assistant", "content": "Conditions:"}
]
```

The response's `text` holds only the continuation, so the script joins `Conditions:` and that value before posting. A prefill ending in whitespace returns a 400 error. Prefills work only on Claude 4.5 and earlier models that aren't retired on the platform in use; all other models return a 400 error. Claude Opus 4.5 is deprecated on Anthropic-operated platforms.